**What's the name of the Claude Platform feature that records Anthropic employees viewing customer prompts, and can any organization use it?**

It is called Access Transparency. The feature creates an audit record of human access to your organization's data by Anthropic personnel, such as an employee viewing prompts and responses that it covers. The records reach you as events through the Compliance API.

Availability is limited to eligible customers, so having a Claude API account doesn't settle whether you qualify. There are two places to find out: the terms of your contract with Anthropic, and your Anthropic account representative.